Ticket types in the Zoom Events API are listed, created, updated and deleted through four endpoints, each with a granular OAuth scope given in the reference file of the partner-built Zoom plugin in Anthropic's knowledge-work-plugins GitHub repository. The scopes follow in that order, and each is also listed with an `:admin` suffix.

```
zoom_events:read:list_ticket_types
zoom_events:write:ticket_type
zoom_events:update:ticket_type
zoom_events:delete:ticket_type
```